**Notes to a teammate building the run progress view**

You're adding a progress panel for dynamic workflow runs in Claude Managed Agents (beta). In a run, a workflow written by the session's agent directs many agents in parallel. Here is what the panel can rely on.

Your input is events. The client never sees the workflow itself, and it doesn't see the calls the agent makes to start and manage runs. It does get the `workflow_run.*` events, such as `workflow_run.created`, `workflow_run.phase_started` and `workflow_run.status_ended`. They arrive on the primary thread's stream. Listing the session's events returns them as well, which helps when the panel opens partway through a run. Don't plan around webhooks, because these events have none.

Thread counts will change. The server creates session threads for a run as its workflow needs them, so don't assume a fixed number up front. Each thread runs an agent from `workflows.predefined_agents` or one the workflow defined. Our agent has no such list, which means the workflow defines all of them.

Idle isn't finished. A run pauses when the session reaches its budget, and it resumes once the budget is raised or removed. Show `workflow_run.status_idle` as paused, expect `workflow_run.status_running` again after a budget resume, and close the row only on `workflow_run.status_ended`.

Convert the cap before showing it. `max_list_cost.amount` is in cents, so `"25000"` means $250.00 and not $25,000. The cap covers the session's total spend, including runs. Don't offer an "add budget" button for an uncapped session: a budget can only be set when the session is created.